**Availability and data handling of Claude API tracing**

API tracing is the Claude Platform feature that emits OpenTelemetry spans for model requests and for tool uses that the API runs. It works with all models, for both the Messages API and Managed Agents. Three platforms offer it: the Claude API, Claude Platform on AWS, and Claude Models on Google Cloud (Anthropic managed).

The feature is eligible for zero data retention (ZDR), with restrictions that apply to Covered Models. A span inherits the ZDR eligibility of whichever feature produces it. The applicable endpoint is `/v1/messages`. Claude Managed Agents isn't eligible for ZDR, so being able to trace a Managed Agents session does not make it ZDR eligible.

HIPAA status is different. API tracing is not HIPAA eligible, though HIPAA organizations can export metadata. A data-handling restriction can also show up in what spans contain. When a destination, meaning the OTLP endpoint configured to receive spans, uses **Full content** and its spans still lack prompts and responses, a HIPAA or FERPA data-handling restriction between the organization and Anthropic might be the cause.

Custody of the data depends on its route. Spans produced by the Claude SDK travel straight from your environment to your exporter. Once span data has been delivered, the service you selected holds it outside Anthropic, and that service's retention rules and access controls govern it.